**What else lands in a customer-held EFS bucket**

Letting an end customer hold the encryption key and bucket changes where findings of possible misuse end up. A platform offering Enterprise Frontier Safeguards (EFS, in beta) on Google Cloud should expect automated review's findings about that customer to arrive in the bucket the customer holds. Those findings are called Safety Cases, so the customer's bucket is the place to look for that customer's Safety Cases.